**Could someone list the rules for when a Claude response goes into history in an async-tools loop? Mine feel ad hoc.**

Anthropic's Python loop for async tools on the Messages API, where slow calls are answered `"running"` and finished later, follows three rules for `messages`:

1. A response with tool calls is appended only after the hold ends. The hold is the time your application leaves a `wait` call unanswered. Storing late means an error during the hold leaves no call unanswered.
2. An empty response is never appended.
3. A response whose `stop_reason` is neither `tool_use` nor `end_turn` is left out. One example is `max_tokens`, which can cut a tool call short. The example loop ends there.

```python
if response.stop_reason not in ("tool_use", "end_turn"):
    return
```